**I'm an admin for our Claude organization. My understanding is that I can put the artifacts new hires need at the top of our Explore page, even ones the creator didn't add. Correct?**

Correct, with one exception. On a company's Explore page, announced by Anthropic on December 9, 2026, admins can feature the most useful artifacts (things made by describing them to Claude) at the top, such as those new hires should see first. Owners, admins, and people they choose can feature work that its creator didn't add. The exception is when the creator turned off "Show on Explore"; that work can't be featured.